**Primary vs. secondary release manager in MCP: what does each one actually do?**

The primary release manager coordinates six things for a Model Context Protocol (MCP) release:

- the release calendar
- scheduling of reviews for SEPs (Specification Enhancement Proposals)
- the soft and hard freezes
- SDK readiness
- publication of the release
- release communications

The secondary release manager has a supporting job with an eye on the future. They help maintain the SEP review queue and the handoff notes, and they prepare to lead the next release cycle, because the secondary becomes primary for the following release. Freeze coordination for the current release sits with the primary, while approving any change after hard freeze is up to the Core Maintainers.